Shopify's deployment of Claude produced three results, as reported in Anthropic's "The Enterprise AI Transformation Guide for Retail." Merchants reach their first sales in days rather than weeks. Analytics insights are accessible without technical expertise. Inside the company, employees across departments build sophisticated internal applications in minutes, and teams create their own tools without waiting for engineering support.